**Should I keep refreshing the session page in the self-hosted Claude Managed Agents console? And where would an approval prompt appear?**

The session's page updates as the agent works, so you can leave it open and watch. When a tool call waits for your decision, the prompt is on that tool call's own card, which shows two buttons: **Approve** and **Deny**.

One detail trips people up. During that wait, the session's badge says **Idle**. So if you see **Idle** on a session, look through the page for a card with those buttons before concluding that the agent has nothing left to do.